# Automating part of a branding check for a Claude Managed Agents product

Anthropic's branding rules for partners integrating Claude Managed Agents (beta) rule out four names when a product references Claude: "Claude Code", "Claude Code Agent", "Claude Cowork" and "Claude Cowork Agent". A short Python test can scan interface strings for them. Because the two longer names contain the two shorter ones, matching the short forms catches all four.

```python
BLOCKED = ("Claude Code", "Claude Cowork")

ui_strings = {
    "picker.option": "Claude Agent",
    "agents_menu.entry": "Claude",
    "splash.title": "Claude Cowork Agent",
}

for key, text in ui_strings.items():
    if any(name in text for name in BLOCKED):
        print(f"not allowed: {key} = {text!r}")
```

The script flags `splash.title`. It passes `picker.option`, and correctly so, since "Claude Agent" is the preferred label for a dropdown menu.

Two rules are beyond a string match and need a human reviewer.

The first is context. The value of `agents_menu.entry` is the bare word "Claude", which is allowed when it appears within a menu already labeled "Agents". The script cannot see where the string is rendered, so someone has to confirm the menu's title.

The second is artwork. The rules cover visuals as well as names: Claude Code-branded ASCII art is not allowed, and neither are visual elements that mimic Claude Code. A startup banner drawn in text characters or a copied screen design could break this rule while containing none of the blocked names, so banners, icons and screenshots should go through a visual review.